A senior analyst has just raised her forecasts by 7% after a good quarter and asks whether she can leave her view of the stock's value as it was. The earnings-analysis skill's best-practices guide, part of the earnings-reviewer plugin in Anthropic's anthropics/financial-services repository, offers a rule of thumb: if estimates change by more than 5%, the price target (PT) usually changes too. Skipping a price target update after a material change in estimates is listed as a mistake.

The word is "usually", so a target can stay put, but an unchanged target should be explicitly maintained in the report. The earnings update should also explain the valuation methodology and confirm or change the rating with a clear rationale. It must connect the results to the investment thesis and rating, and the thesis is assessed and updated if needed.